To create a design, deck or document with Claude, a user can simply ask for it in any conversation. Claude calls the resulting items artifacts, and there is a dedicated place both for starting new ones and for finding earlier ones. That place, where everything the user has made gets saved, is the Artifacts tab.